**What do I have to fill in before using `prompts/01-dependency-map.md` from the Claude Code Migration Kit?**

There are three placeholders. `[your dependency mechanism]` is whatever the script should parse to find dependencies in your codebase: imports, include directives or build files. `[crate / package / module]` is the boundary in the target language to which the file graph gets condensed for a second cycle check. `[reviewer model]` is the model that runs the two skeptic reviewers who verify the map. You don't pick that last value on the spot, because it comes from the Model plan that was signed off at the feasibility gate.